**Q: I generate reports and need fine control over prose, lists and markdown. Does Anthropic suggest any wording?**

For detailed control, Anthropic's article "Best practices for prompt engineering for 2026" (November 10, 2025) recommends being explicit about formatting preferences, and it supplies a sample instruction. The first two paragraphs read:

```
When writing reports or analyses, write in clear, flowing prose using complete paragraphs. Use standard paragraph breaks for organization. Reserve markdown primarily for inline code, code blocks, and simple headings.

DO NOT use ordered lists or unordered lists unless you're presenting truly discrete items where a list format is the best option, or the user explicitly requests a list.
```

Lists are therefore allowed in two cases: truly discrete items, or an explicit request from the user. The sample ends by asking that items be incorporated naturally into sentences instead of being bulleted.